# A custodian's timeline under the legal-hold skill's default notice

A custodian is a person asked to preserve material for a dispute. This timeline follows one through a hold drafted from the default template of the `legal-hold` skill, which belongs to the litigation-legal plugin in Anthropic's claude-for-legal repository.

**On receipt.** Preservation starts at once. It extends past the inbox to sent, archived and deleted email folders, and also covers Slack, Teams and other messaging platforms, shared drives and cloud storage, personal devices used for company business (BYOD), paper documents, voicemails, calendar entries and meeting notes.

**Within three business days.** The custodian is asked to acknowledge the notice by whichever route it names: reply, link or form.

**Throughout the hold.** Potentially responsive material must not be deleted, modified, destroyed or disposed of. Auto-delete and "Inbox Zero" cleanups of email or messaging are barred. When it is unclear whether an item is covered, the template says to keep it, erring on the side of preserving.

**At periodic intervals.** The notice warns that the custodian may be asked to reaffirm compliance.

**If the custodian leaves the company.** At the next refresh, the skill treats the departure as a preservation action item and logs it separately in the matter's `history.md` as requiring action. The former employee's files and email archive need IT-level preservation, which a notice to the person alone does not provide.

**At the end.** The obligation continues until the custodian receives written notice that the hold has been released.